Every time Lena opens a new conversation with Claude, she retypes the same paragraph about her zebrafish model. She also keeps a browser folder of journals she means to scan weekly but rarely does, and when a new model is announced she has no way of judging whether it helps her.

AI Fluency for Scientists (beta) on Claude Academy has learners build three things that match these frustrations. The first is a workspace where Claude already knows their research, so the repeated explanation stops. The second is an agent that finds new papers in their field and sends a report every week. The third is a benchmark of five tasks that shows whether a new model does better at their work. Lena finishes the course with all three in hand.